**Schema question: I'm storing Compliance API user preferences in a table. Should the key be organization plus user, or just user?**

The user ID is enough for the text itself. The beta user preferences endpoint (Claude Enterprise organizations only) returns two values, and each is an account-level setting:

- `conversation_preferences` holds what the person entered under **Instructions for Claude** in claude.ai.
- `cowork_global_instructions` holds their **Global instructions** from Cowork.

Because the settings belong to the account, a member of three Claude Enterprise organizations produces identical text from all three calls to `GET /v1/compliance/organizations/{org_uuid}/user_preferences`. Keying on organization plus user would store the same strings three times. If you want to record which organizations returned the person, keep that as a separate membership table.